"Building with Claude in Europe: Agent Fundamentals" includes insights drawn from customer deployments across Europe. In this on-demand webinar about building AI agents with Claude, Anthropic and Mesh-AI cover three aspects of those deployments: deployment patterns, regulatory considerations and measurable outcomes. Adriaan Engelbrecht of Anthropic and Steve Bryen of Mesh-AI are the featured speakers.